A hobbyist's bot signs in to Zoom without trouble, but each attempt to enter her book club's weekly call is turned down for bad input. She isn't sure which value is at fault.

In the Zoom Meeting SDK for Windows, `Join` returns `SDKERR_INVALID_PARAMETER` when the join parameters are invalid. The Zoom plugin's Windows reference, in Anthropic's knowledge-work-plugins repository, offers four checks. The meeting number must be a correct `UINT64`. The meeting password must be valid. The `userName` field, which holds the display name, must not be empty. Finally, strings must be converted to `wchar_t*` correctly, because fields such as `userName` are declared as `const wchar_t*`. The reference holds the text in a `std::wstring` and passes its `c_str()` pointer:

```cpp
std::wstring userName = L"Bot User";
params.userName = userName.c_str();
```

She goes through the four in order.